Three calls can fit in one thread when CAIS's assistant, CAISey, first asks which household is meant: the opening question, Claude's reply with the household's name, and one follow-up for any fields the answer did not state. The count reaches three because naming the household is not treated as the read's follow-up. This allowance is written into `ask-caisey.md`, the file of CAISey rules in Anthropic's Claude for Financial Advisors plugin.